An integration engineer at a retailer exposes hundreds of tools through one Model Context Protocol (MCP) server. Clients pull in the whole list at the start even when a task needs only two, so he has been splitting the server into smaller ones by hand.

The planned answer is progressive discovery, listed in the MCP roadmap of 2026-11-16 under "Improved Primitives." The Core Primitives Working Group, forming during this period, would define an experimental server-side discovery mechanism. Clients would learn about tools and resources as they need them instead of ingesting the full catalog up front. The effort targets servers with large sets of tools, resources and other primitives.

It is also meant to have a defined interaction with the caching work under "HTTP-Native Transport Unification and Hardening." This is a roadmap item rather than a commitment, so his workaround stays for now while he follows the group.